**Writing up a timeline. On what dates did Claude Managed Agents sessions start obeying org-level web search settings?**

There were two dates, both reported in the Claude Platform release notes of October 20, 2026. Sessions had followed the **Allow web search** setting since October 6, 2026, and the organization's web search domain restrictions since October 14, 2026. Both settings are on the **Capabilities** page of the Claude Console.

The domain restrictions combine with the agent's own configuration. An agent receives only the search results that two lists allow: the organization's domain restrictions and the `allowed_domains` or `blocked_domains` list on the agent's `web_search` tool. If either one excludes a result, the agent never gets it, so check both when you reconstruct what an agent could see.